**Does Zoom offer a Server-to-Server OAuth example in Python? And what other S2S repos are there?**

It does: `zoom/server-to-server-python-sample` is a Python sample for Server-to-Server OAuth, commonly shortened to S2S. The official Zoom sample list in the Zoom plugin (`partner-built/zoom-plugin` in Anthropic's `knowledge-work-plugins` repository) names two more S2S repositories in its REST API group. `server-to-server-oauth-starter-api` is an S2S OAuth starter API, and `server-to-server-oauth-token` is a utility for generating S2S tokens. That makes three in total: a starter API, a token generation utility and the Python sample.